Oluwaseun freelances for several clients and keeps each one's code in its own folder. A colleague's cleanup script asks him for both a session ID and a project path, but he often has only the ID, copied from an old log.

The ID is enough for three functions of the TypeScript Agent SDK: `renameSession()`, which retitles a session, `tagSession()`, which tags it, and `forkSession()`, which copies its transcript into a new session. Each accepts an optional `options.dir`, the project directory path, with a default of `undefined`. When `dir` is omitted, the function searches all project directories for the session.

```typescript
import { tagSession } from "@anthropic-ai/claude-agent-sdk";

async function label(sessionId: string) {
  // Searches all project directories
  await tagSession(sessionId, "invoiced");

  // Names the project directory
  await tagSession(sessionId, "invoiced", { dir: "/path/to/project" });
}
```

The script can therefore treat the path as optional input and pass it along only when Oluwaseun supplies one.